`allowedWorkspaceFolders`, an administrator setting on third-party (3P) deployments of Claude Desktop, began to govern two more parts of the Code tab in v1.37937.0 (2026-08-25). The release changed the Code tab's file pane and its git panel so that both follow the value the administrator has set.